**Second request in a tool search conversation: what goes in `tools`?**

The same array as in the first request. When you continue a Claude API conversation that uses the tool search tool, you resend the search tool plus every deferred definition, whether or not Claude has discovered it yet. The `defer_loading: true` flag controls what enters Claude's context window, not what you transmit. The API needs the full definitions on its side to run searches and to expand `tool_reference` blocks, the pointers to discovered tools. A minimal array that you would repeat on each turn looks like this:

```json
[
  { "type": "tool_search_tool_bm25_20251119", "name": "tool_search_tool_bm25" },
  {
    "name": "my_tool",
    "description": "Full description here",
    "input_schema": { "type": "object" },
    "defer_loading": true
  }
]
```